**Q: Why does the trade-study-report skill spell out that lower mass is better? Isn't that obvious?**

Obvious or not, it gets stated. In the trade-study-report skill of the Claude for Manufacturing plugin, every criterion has a direction. Lower is better for mass, cost, lead time and defect rate, while higher is better for stiffness, first-pass yield and demonstrated margin. Claude is told to state the direction explicitly for each criterion, even the obvious ones, before computing a single weighted total, because a backward direction leaves no sign in the arithmetic. The skill's sample wording reads: "Mass: lower is better, so a 0.351 kg variant scores higher than a 0.418 kg one on this criterion. Confirmed against the matrix header before computing totals."